The IP allowlist (beta) for Claude Platform and Claude Enterprise takes public addresses only: the ones your traffic uses as it leaves your network. A private range like `10.0.0.0/8` should stay off the list. Take care when an exit point is a shared proxy. Once that proxy's address is listed, an attacker holding a leaked key or a stolen sign-in could potentially use the credential through the proxy.